Three jobs are on the list for a museum's cataloguing agent: query the collection database, edit caption files, and search the web for an artist's background. The developer assumes each needs a completely different integration.

Claude API tools fall into three categories, and two of them share one execution model.

- **User-defined tools** are client-executed, and the developer writes the schema. The database query fits here.
- **Anthropic-schema tools** are also client-executed, but Anthropic publishes the schema. Caption edits fit `text_editor`.
- **Server-executed tools** run on Anthropic's side. The artist search fits `web_search`.

In the first two categories the flow is identical: the response contains a `tool_use` block, the museum's code runs the operation, and a `tool_result` block goes back. They differ in who authored the schema. In the third category, the developer enables the tool in the request and Anthropic runs the code.